**Upgrade checklist: changing the model behind a Claude bash tool integration**

A Python service calls the Claude API with `claude-opus-4-6` and the bash tool, which lets Claude request shell commands for the service to run. The team wants to try `claude-opus-5-6`.

**1. Confirm the current model is supported.** In the Claude 4 generation, the tool works with `claude-haiku-4-5-20251001`, `claude-sonnet-4-6`, `claude-opus-4-5-20251101`, `claude-opus-4-6`, `claude-opus-4-7` and `claude-opus-4-8`. The service's present model is among them.

**2. Confirm the target is supported.** The remaining supported models are `claude-haiku-5-5`; `claude-sonnet-5`, `claude-sonnet-5-5` and `claude-sonnet-5-6`; `claude-opus-5`, `claude-opus-5-5` and `claude-opus-5-6`; `claude-fable-5`, `claude-fable-5-1` and `claude-fable-5-2`; and `claude-mythos-5`, `claude-mythos-5-1`, `claude-mythos-5-2` and `claude-mythos-preview`. The target appears in the Opus group.

**3. Leave the tool definition alone.** Its two required fields do not depend on which of these models is chosen. `type` identifies the tool version, which is currently `bash_20250124`, and `name` must remain `bash`. The date in `type` belongs to the tool, so a newer model is no reason to edit it.

**4. Send a minimal request with the new model.** Using the Anthropic Python SDK:

```python
client = anthropic.Anthropic()

response = client.messages.create(
    model="claude-opus-5-6",
    max_tokens=1024,
    tools=[{"type": "bash_20250124", "name": "bash"}],
    messages=[
        {"role": "user", "content": "List all Python files in the current directory."}
    ],
)

print(response)
```

Compared with the same request on the old model, only the `model` argument differs. The `tools` list still holds one entry with two keys.